**Q: I'm new to this. Which tools in the OpusClip plugin for Claude have to do with getting a video in and managing it afterward?**

Look at the tools for uploads and projects. OpusClip is a Claude marketplace plugin that turns long videos into short clips, and its listed tools in this area include these four:

```
opusclip_create_upload_link
opusclip_submit_project
opusclip_list_projects
opusclip_share_project
```

One name concerns creating an upload link. The other three act on projects: submitting one, listing them, and sharing one. For context, the OpusClip listing says that you submit a video file or a YouTube URL for AI clipping, and that the plugin works on the footage you provide.